The FDA clinical protocol template in Anthropic's clinical-trial-protocol skill states where authorization for a Certificate of Confidentiality (CoC) comes from. It comes from the National Institutes of Health (NIH) through section 301(d) of the Public Health Service Act (42 U.S.C. 241(d)), which gives the Secretary of Health and Human Services the authority to protect the privacy of study participants. For more details, the template points readers to the NIH Certificate of Confidentiality Kiosk.